`/ship`, Claude Code's pull request command, offers its commit, push, and replies to everyone who has the command on GitHub. On GitLab, Bitbucket, and Azure DevOps, those three aren't available with a Claude API key or in a HIPAA-ready organization, and they aren't yet available through a Claude apps gateway or a cloud provider such as Amazon Bedrock. Such sessions can still get a review and a limited watch, a watch being Claude's ongoing work on the pull request.